Suppose Terraform applies a set of instructions for Claude, and a day later a colleague has overwritten them in claude.ai. Or suppose nothing has gone wrong yet, but the team wants setting changes routed through its pipeline, the scripts or Terraform configuration calling the beta Claude Tag API that Claude Enterprise organizations can use. Either case is a reason to enable Claude Tag read-only mode, which refuses most manual changes.